Deduplication by `id` is the step that comes before any count in a Security posture detection rule. Activities from the Compliance API Activity Feed that sit in your security information and event management (SIEM) system each have an `id`, and a rule should reduce them to one per `id` before tallying. Anthropic's sample rule for bursts of attestation changes counts distinct values in its final line:

```sql
| where count(distinct id) >= 10
```